# Conversion Checklist: From the Claude API to AWS or Google Cloud in Terraform

A provider block written for the Claude API can't be reused unchanged on a cloud platform. This checklist covers the beta `anthropics/anthropic` Terraform provider on two of them: Claude Platform on AWS, and Claude Models on Google Cloud (Anthropic managed).

**1. Remove `organization_id`.** The Claude API requires this UUID (found on the Claude Console's Organization settings page or in `ant auth status` after a login), and a configuration passes it to the provider block through a declared variable, set for example with `TF_VAR_organization_id`. Both cloud platforms refuse it.

**2. Remove `profile`.** Both platforms refuse that argument too.

**3. Add the platform's settings.** Declare the variables used here.

Claude Platform on AWS:

```hcl
provider "anthropic" {
  platform       = "aws"
  aws_region     = var.aws_region
  aws_account_id = var.aws_account_id
  workspace_id   = var.workspace_id
}
```

Claude Models on Google Cloud (Anthropic managed):

```hcl
provider "anthropic" {
  platform             = "google_cloud"
  google_cloud_project = var.google_cloud_project
  workspace_id         = var.workspace_id
}
```

**4. Set `workspace_id`.** It is optional on the Claude API, so the old block may lack it. Both cloud configurations set it.

**5. Switch credentials.** The provider authenticates with AWS credentials or Google Cloud credentials in place of Claude API credentials.

**6. Check every resource.** Fewer resources are available on these two platforms than on the Claude API. The Terraform provider docs cover which ones.